**Claude Tag's hand-off to work in progress**

A hand-off is what Claude Tag does, under the default **Respond automatically** option, when a channel message adds to something it is already working on in another thread. An example is a new detail about a bug it is investigating. Claude passes the message to that working session instead of replying and posts nothing in the channel. Anything the new information changes is reported in the thread where the work is happening.